`thinking_tokens`, found at `usage.output_tokens_details.thinking_tokens` in a Claude API response, counts the billed output that went to Claude's reasoning and excludes progress updates. Progress updates are still billed: they count toward `output_tokens` at their full length. One more effect of thinking on a request is that, while thinking is active, the Claude API adds a system prompt that supports it.